**If prompts, tool output and approvals all hit the same Managed Agents path, how does the session tell them apart?**

By the `type` field on each event. Claude Managed Agents (beta header `managed-agents-2026-04-01`) accepts all three at `POST /v1/sessions/$SESSION_ID/events`, and each one sits inside a top-level `events` array in the request body:

- `user.message` gives the agent a message from the user.
- `user.custom_tool_result` returns the output of a custom tool that your client ran.
- `user.tool_confirmation` answers a paused tool call with `allow` or `deny`.

Only the object inside the array changes from one request to the next. A user message, for instance, is sent as:

```json
{
  "events": [
    { "type": "user.message", "content": [{ "type": "text", "text": "Review the auth module for security issues" }] }
  ]
}
```